Once a skill on Claude Platform is no longer wanted, the Skills API request that gets rid of it needs the skill's ID in the path. That path, `/v1/skills/{id}`, is the same one used to retrieve the skill, so the HTTP method decides the outcome: `GET` reads the skill and `DELETE` removes it. The removing form, `DELETE /v1/skills/{id}`, is named Delete Skill.